**How to steer and test a Claude classifier without fine-tuning**

This procedure builds a ticket classifier on the Claude API using techniques recorded in the Claude Cookbook guide "Retrieval augmented generation" (July 2, 2024). The technique in step 2 was described for older Claude 3 models.

**1. Put the knowledge in the prompt.**
Prompt engineering means shaping behavior through what is sent to the model, whereas fine-tuning trains the model further. Prompt engineering offers two advantages. The model's general knowledge stays intact, while fine-tuning risks catastrophic forgetting, the loss of that knowledge. Prompting also does a better job of helping the model understand and use external content, such as category definitions retrieved from a knowledge base.

**2. Influence the response with a final assistant message.**
A developer could shape Claude's reply by adding content with the "assistant" role as the last entry of the messages list:

```python
messages = [
    {"role": "user", "content": "Classify as billing or shipping: My parcel is late."},
    {"role": "assistant", "content": "Category:"},
]
```

Both details were essential. The entry had to be in the last position, and it had to use the "assistant" role. Simulating a conversation with earlier user and assistant messages is a different mechanism.

**3. Develop test cases.**
This is the first of two steps that precede a classification evaluation on Claude. For the ticket classifier, the cases could be sample tickets paired with their expected categories.

**4. Consult Anthropic's guide to developing test cases.**
This is the second step. Building a strong input prompt is not one of the two listed steps and does not stand in for reading the guide.

**5. Run the evaluation.**
With the test cases developed and the guide consulted, the classification evaluation can begin.